A config template for an astronomy club's telescope-image agent writes `0` into any field marked "unlimited". The developer wants two restrictions gone: the wait on quiet sessions and the cap on simultaneous tool calls.

One shared value won't do for the `ant` CLI worker, which serves `self_hosted` environments in Claude Managed Agents (beta). Each limit has its own off value:

- `--max-idle` controls how long the worker waits while a session is idle. Its default is `60s`, and `0` turns the timeout off.
- `--max-concurrent-calls` controls how many of a session's tool calls run at the same time. Its default is `1`, and `-1` turns the limit off.

```bash
ant beta:worker poll --max-idle 0 --max-concurrent-calls -1
```

If the poller has an `--on-work` script, it ignores both flags, and they belong on the `ant beta:worker run` command that the script starts.